**FAQ: What works in Claude Desktop on Linux?**

*Is the Linux app a finished release?*
Claude Desktop is available on Linux as a beta, alongside the macOS and Windows apps.

*Do I need to pay to use it?*
Chat is open to all six plans: Free, Pro, Max, Ultra, Team, and Enterprise. Claude Cowork, the visual interface for handing off multi-step tasks, requires a paid plan (Pro, Max, Ultra, Team, or Enterprise) and is supported on Linux.

*Is computer use supported?*
No. Computer use isn't available in Claude Desktop on Linux.

*Why might the global hotkey behave differently on my machine?*
The global hotkey is called Quick Entry. It works on X11. Under native Wayland it relies on the GlobalShortcuts portal of your desktop.

*Can I speak instead of typing?*
Dictation inside chats works. The "Dictate a new chat message" shortcut, however, isn't available on Linux. To dictate outside Claude, quick write (beta) works in almost any app on X11 for people on the Free, Pro, Max, and Ultra plans.

*Can I switch between the Stable and Latest release channels?*
Not on Linux. Release channels, which control the version the app gets when it updates, exist in Claude for Mac and Claude for Windows. The Linux app doesn't update itself. When it's installed from Anthropic's apt repository, new versions come through `sudo apt update && sudo apt upgrade`.